**Q: I assumed I should open a fresh conversation in Claude Duet for every request. Is that the right way to use it?**

There's no need for that. Claude Duet (research preview), the proactive agent you message like a trusted coworker, works from one ongoing conversation, called the main thread. The Chat tab in the Claude Duet phone app keeps that thread in one place, so Claude Duet picks up where you left off when you return. A quick reply and a weeklong project both start there, by typing or by voice. If one topic keeps coming up and you want it apart from the main thread, you can add a separate channel for it.